**Q: "Client toolset" keeps coming up around computer use on the Claude API. What is that, and where do the options go?**

A client toolset is a single entry in the request's `tools` parameter that has no `name` and declares a fixed set of member tools. Computer use and browser use are both declared this way, so one entry brings in the whole group of members.

Options are split across two levels. On the toolset entry itself, you can set `cache_control` and `allowed_callers`. The `defer_loading` property is set for each member tool of the toolset. An ordinary single tool definition is different, since it can carry all three properties directly, so code that builds normal tool entries needs a separate path for computer use and browser use.